The updated Workbench at platform.claude.com/playground in the Claude Console did not support saved prompts, variables, or evals, as the sunset notice of July 17, 2026 warned. That notice concerned the legacy Workbench, whose access was set to end on August 17, 2026. Users could export any data they wanted to keep from two places: the banner, and their **Organizational Settings**.